**Q: Structured outputs are listed as "qualified" for Zero Data Retention. What's the qualification?**

Zero Data Retention (ZDR) eligibility for structured outputs on Claude Platform comes with two conditions. First, the JSON schema that you send to shape Claude's response is cached, for up to 24 hours since it was last used. The schema is the only thing cached: your prompts and Claude's outputs are not stored. Second, restrictions apply to Covered Models, so check whether the model you call is one of them before relying on these terms. The 24 hours are counted from the most recent use of the schema, not from the first time you sent it.